"I'd love to give this context to Claude, but it lives on the web." Whenever that thought comes up, the answer is Claude in Chrome, which lets Claude read, click and navigate websites in the Chrome browser. The clearest case is a task inside a browser-based tool with no connector linking it to Claude. A practical first step is to pick one such task, describe it in Claude Cowork, and let Claude work in Chrome.